PlaceCall, a plugin in the Claude marketplace that makes AI phone calls to US businesses, is connected by signing in with Google or email. A PlaceCall account is created automatically and comes with free credits. Both calls and place suggestions, meaning suggested businesses to call, use prepaid credits from that account.